Suppose a Claude Messages API request should offer the browser tool family with one member taken out and everything else untouched. Because the toolset's `configs` overrides are sparse, only the unwanted member has to be named, and the unnamed members run on their default settings. When the member to remove is `type`, the `tools` array of the `POST /v1/messages` body looks like this:

```json
[
  {
    "type": "browser_toolset_20260801",
    "configs": {"type": {"enabled": false}}
  }
]
```